**Q: My teammates and I keep typing out the same long, multi-step request in Claude Code, week after week. Is there a way to save it as something we can all just call up?**

Make it a skill. In Claude Code, a skill is a reusable interface for a complex multi-step workflow that runs repeatedly. Define it once in `.claude/skills/`, and from then on it can be invoked with `/skill-name`, or Claude can load it automatically when a task matches its description. Anthropic's April 7, 2026 subagents guide says skills fit well when certain actions get run regularly, when different team members need access to the same complex operation, and when it matters that the team performs certain tasks in a standard way. A long request shared by several people and repeated weekly matches those conditions.